While filling in the event handlers for a Windows trading-education app, a contractor finds three extra screen-presentation events. One of them concerns windows left out of a presentation, and she wonders whether it deserves real code on Windows.

These are further share callbacks of `IZoomVideoSDKDelegate`, the event class of the Zoom Video SDK, shown in the Windows template of the Zoom plugin for Claude (anthropics/knowledge-work-plugins). `onShareSettingChanged` fires when share settings change. `onSharingActiveMonitorChanged` fires when the active monitors displaying the share change. `onUnsharingWindowsChanged` fires when the list of unsharing windows changes, and it is macOS only even though it appears in the Windows template.

```cpp
void onUnsharingWindowsChanged(IVideoSDKVector<void*>* windowsList,
                               IZoomVideoSDKShareHelper* pShareHelper,
                               IZoomVideoSDKUser* pUser,
                               IZoomVideoSDKShareAction* pShareAction) override {}
```

Because all delegate methods must be implemented even if empty, she keeps this one with an empty body and writes logic only for the other two.